When testing shows that Claude has lost something it needed from one particular tool's output, a developer can take that tool out of the clearing process altogether. Tool result clearing, the `clear_tool_uses_20250919` strategy in the Claude API's context editing beta (header `context-management-2025-06-27`), exempts no tool by name unless told to. Naming the tool means that neither its uses nor its results are ever cleared, at the price of the context space they keep occupying. The list that holds those names is `exclude_tools`.